# Questions to Settle Before Injecting Video into a Zoom Video SDK Session

**Does the project fit raw video injection?** The "Send Raw Video" example for Windows gives four use cases. One is a virtual camera with custom content. The others are applying video filters or effects, playing back pre-recorded video, and showing computer-generated graphics.

**Where is code to start from?** The example itself, written in C++, sits in the Zoom plugin at `partner-built/zoom-plugin` in Anthropic's knowledge-work-plugins GitHub repository. For Zoom's official version, it directs readers to `VSDK_sendRawVideo` in the videosdk-windows-rawdata-sample repository.

**Is the content in RGB?** If so, it needs converting. The example specifies the YUV color space, with frames in YUV420 (I420) planar format.

**Which size and speed will it run at?** The choice is among 90p, 180p, 360p, 720p and 1080p, and the ceiling is 30 frames per second.

**How much memory does one frame need?** I420 splits a picture into three planes. The Y plane stores brightness and occupies width × height bytes. The U and V planes store color at half the width and half the height, so each one is a quarter as large as Y. The example's test pattern generator works from those halved dimensions:

```cpp
int uvWidth = width / 2;
int uvHeight = height / 2;
```

Its send loop sizes three separate buffers to match, with `ySize` equal to width times height for Y and `uvSize = ySize / 4` for each of U and V.